The internal tools team at a bike-rental company generates reporting screens with the Claude API. While moving from an earlier Claude generation to a current model, an engineer sends a four-word request, "Create an analytics dashboard," and wants something richer than a bare chart.

Modifiers fit this goal. A modifier is wording added to an instruction that asks for more quality and detail, and such wording can improve the output of current Claude models, including Claude 4.6 and later models and Claude Haiku 4.5. The engineer keeps the task and adds two sentences:

```text
Create an analytics dashboard. Include as many relevant features and interactions as possible. Go beyond the basics to create a fully-featured implementation.
```

The subject of the request hasn't changed. The added sentences tell Claude how complete the implementation should be.